**Is there a quick way to see whether my Claude Managed Agents setup follows Anthropic's security recommendations?**

Yes. In Claude Code, run this command:

```
/claude-api managed-agents-secure
```

The command compares the settings of a Claude Managed Agents agent with Anthropic's published security guide. Your agent's configuration is on one side of the comparison and the guide is on the other, so the standard being applied is the one Anthropic has published. The output is a report in the Claude Code terminal that lists the settings to change. Anthropic's changelog presents it as a check to run before an agent goes to production.